**Lusha in the Claude Marketplace: An Overview**

Lusha is a plugin listed in the Claude marketplace at claude.com/marketplace/plugins/lusha. Its stated purpose is to prospect, enrich and build call-ready lead lists using Lusha's B2B (business-to-business) intelligence platform. Prospecting means searching for potential customers, and enrichment means adding details, such as a phone number, to a record about a person or company. The plugin draws on verified phone numbers, company signals and lookalike targeting, which is the search for companies or contacts that resemble a set of references.

The marketplace listing describes Lusha itself as a B2B database and sales intelligence platform. By that description, Lusha has 300M+ verified contacts, direct emails, phone numbers and mobile numbers, together with actionable buyer signals. The listing says the platform is used for prospecting, data enrichment and lead enrichment across sales, marketing and RevOps (revenue operations) workflows.

Once Lusha is connected to Claude, the listing says, a user can access verified B2B data, contact data and company data without leaving the chat.

Six components are listed as included in the plugin:

1. enrich-contact
2. lookalike-prospect
3. outreach-research
4. outreach-sequence
5. prospect
6. save-or-export

Three of them (enrich-contact, lookalike-prospect and prospect) find or look up people and companies, two (outreach-research and outreach-sequence) prepare outreach, and save-or-export stores the results or exports them.